**What the Claude API reports about each member**

For every organization member, the Claude API gives the person's `name` and `email`, their organization `role`, an `id` such as `user_01WxYzAbCdEfGhJkMnPqRsTu`, and the moment they joined, stored in `added_at` as an RFC 3339 datetime like `2024-10-30T23:58:27.427722Z`. A `type` field is also present and never differs from `"user"`. These six fields make up the `BetaOrganizationUser` object, which the beta List Users endpoint, `GET /v1/organizations/users`, returns.